A developer at a hospice network is unsure how two things on the company's Anthropic account relate: a Business Associate Agreement (BAA) and Legacy Zero Data Retention (ZDR). She needs to place a safeguarded Claude policy-search tool and a summarizer that reads protected health information (PHI).

The HIPAA Implementation Guide at https://trust.anthropic.com/resources is where she checks what the BAA covers. Suppose it turns out that coverage doesn't rely on Legacy ZDR. Enterprise Frontier Safeguards (EFS), in beta on Claude Platform, then still runs in a new organization, and the company contacts its Anthropic account team about that organization before accepting the terms. The PHI summarizer belongs in a separate organization with HIPAA readiness turned on, because EFS isn't covered by a BAA.